CUSIP and ISIN, two types of security identifier, each have a tool of their own in a Claude marketplace plugin for S&P Global data. The CUSIP tool is `get_cusip_from_identifiers`, and the ISIN tool is `get_isin_from_identifiers`. An agent-based system finds this pair in the tool list of S&P - Deterministic Retrieval, which Kensho built.